**Q: My anthropic-sdk-go patch checks an API response at runtime to give a clearer error. Surely that's welcome?**

Not if the code could go on without it. `REVIEW.md` reports as Important a new runtime check of an API response, including a model's tool input, or a new runtime type check of input the caller's types cover. A clearer error for a value that would fail anyway isn't a reason, nor is being more idiomatic or robust. The rule doesn't cover a null check on an optional value, a value that decides a security or permission question, a tool runner parsing a model's tool input into the tool's declared type, or reading into an error body that may not be an object where that read would otherwise throw; the fields read still pass through as-is.